When one of the agents inside a Claude Managed Agents (beta) workflow run, the execution of an agent-written program, makes a tool call that needs your answer, you can respond from the session's primary stream. To see what that agent is doing, use the list, read, and stream operations that apply to any child thread. To halt the work, ask the session's agent to stop the run. Each of these agents works in a separate session thread, which the server creates when the workflow calls for it.